**How to find the right command in the Telegram plugin for Claude Code**

A Claude Code user who has the Telegram plugin and wants to change how access works needs to remember one command, `/telegram:access`. The table matches each task to the place where it is handled.

| Task | Command |
|---|---|
| Manage pairing | `/telegram:access` |
| Manage allowlists | `/telegram:access` |
| Manage policy | `/telegram:access` |

An allowlist is a list of what is permitted. Together with pairing and policy, it is one of the three items that the plugin's marketplace listing places under this command, in the sentence "Manage pairing, allowlists, and policy via /telegram:access."

Some background explains why the command exists. The plugin, published in the Claude plugin marketplace under the name Telegram, gives Claude Code a Telegram channel. It works as a messaging bridge between the Telegram messaging service and Claude Code, and according to its listing the bridge comes with access control built in. The `/telegram:access` command is how a user manages that access control.

As an example, a developer who first deals with pairing and later wants to revise an allowlist uses the same command on both occasions:

```
/telegram:access
```